**`linked_billing_required`: three triggers**

`linked_billing_required` is the Claude API's refusal for an organization that Anthropic has limited to billing customers under Linked billing (beta, Claude Platform OAuth). A user profile is the record representing a customer, and the error appears when:

1. A model request bills no user profile.
2. The billed profile has `access_type` set to `application`. Only `passthrough` profiles are billable.
3. The billed profile is linked to the organization that owns the app, and the app's status isn't **Testing**.